**Why a reported artifact invitation can still be accepted**

A Claude artifact invitation (email invitations are in beta) can remain open even after you've reported it. The cause is the account you were using. When the signed-in address differs from the one the invitation went to, the report only blocks that sender's invitations to the signed-in account and leaves the reported invitation undeclined. A report of this kind is made on the invitation page, through "Didn't expect this? Report this invitation."